**Q: Passing `--reference-audio` in QuickDesign. Can I turn `--generate-audio` off, since I'm supplying audio?**

Keep it on. The QuickDesign skill's voice-continuity reference states that giving Seedance 2.0 R2V (reference-to-video) an audio reference, whether through the `audio_urls` parameter or the CLI's `--reference-audio` flag, does not replace the need for `--generate-audio`. The clip you pass is only a character anchor that tells Seedance 2.0 what the voice should sound like. Each segment still generates its own dialogue audio, with the words taken from the quoted speech in its prompt. `--generate-audio` is on by default, so leave the setting as it is.